In her first week on a machine shop's sales desk, a new coordinator asks what a customer's request for a price normally looks like, so she can learn to recognize one. According to the customer-inquiry-intake skill in Anthropic's Claude for Manufacturing plugin, a request for quotation (RFQ) has no standard format. The skill lists five, and says an estimator might get all of them in one week:

1. A PDF drawing package with "can you do this?" in the email body.
2. A spreadsheet with 40 line items and no drawings.
3. A customer portal export with fields in an unfamiliar order.
4. A phone photo of a marked-up print.
5. A forwarded thread where the requirement is in the fourth message down.

The skill gives Claude a separate handling rule for each format, and this variety is the problem it was written to solve.